**Telling every employee something inside the app**

An IT coordinator emails staff about planned gateway maintenance, and half of them miss it. She would like the note to appear in Claude Desktop itself, which her company runs as a third-party (3P) deployment.

The setting for this is `organizationAnnouncement`, added for 3P deployments in Claude Desktop v5.1231.0 on 2026-11-10. It displays a message from the organization, either as a card on the start screen or as a dialog, and each person can close it. A closed message shows again when its `id` changes. If it has no `id`, a change to its text brings it back.

Order matters for her rollout: she updates all devices before putting the setting in a device profile.